**Q: How do I put a literal dollar sign before a number in a Claude Code skill? Also, do stdio MCP servers get the session ID when I resume?**

For the dollar sign, use a backslash. Claude Code 2.1.163 added the `\$` escape syntax for skills, which includes a literal `$` before a digit in a command body. Write `\$` wherever the dollar sign needs to appear as an ordinary character ahead of a number.

On the second point, version 2.1.163 also changed what stdio MCP servers receive. When a session is resumed with `--resume`, those servers now get the same `CLAUDE_CODE_SESSION_ID` value that hooks and Bash get.